Mastodon drafts that include images or charts can get accurate image descriptions, accessible chart summaries and media notes from a skill made by Automations.app. Its Claude marketplace listing states that it steers clear of invented visual content, accessibility omissions and sensitive details. That skill is mastodon-media-alt-text, found in the Mastodon Posts Skills - Automations.app plugin.